For work on campaigns, the Claude marketplace listing of the lemlist plugin names three tools. One name starts with "create" and two start with "get": `create_campaign_with_sequence` is the first, while `get_campaign_details` and `get_campaign_sequences` are the other two. Managing lemlist campaigns is among the uses that the listing describes for the plugin.